Midway through routing snowplows for a small city, Claude calls a road-conditions tool. The developer of this dispatch agent worries that Claude will have forgotten why it asked once the result comes back in a new request, so she considers copying notes into the next prompt.

No notes are needed. On every Claude model, thinking from earlier requests of the current turn stays in the context when the next request is served. A turn here means the whole tool loop, up to Claude's full response. The behavior is the same on `claude-opus-4-7`, `claude-sonnet-5-6` and `claude-haiku-5-5`.

Her code does have one duty on the Claude API: return the assistant message whole with the tool result, including every `thinking` and `redacted_thinking` block in its original order. Dropping all of them makes Claude lose that reasoning even without an error. The retained thinking is billed as input.